A streaming request to the Claude Messages API can begin normally and still fail partway through, because the API occasionally delivers errors inside the event stream itself. The outer `type` of such a payload is `"error"`, and a nested `error` object gives the specific type and message. High usage, the situation behind HTTP 529 for non-streaming calls, can produce `data: {"type": "error", "error": {"type": "overloaded_error", "message": "Overloaded"}}`. The SSE name on this event is `event: error`.